Copying transcript snippets into a chat window and typing "how do I fix this?" is how a developer at a ticket-resale site has been handling flagged sessions from her pricing agent on self-hosted Claude Managed Agents.

Risk detection has a shorter route. In a finding, which is one risky act in a session, look under **Fix with Claude Code** and use **Open in**. It passes a ready-made prompt for the fix either to Claude Code in the terminal or to Claude Desktop. That prompt gives Claude Code three instructions: confirm the finding, propose the smallest change, and wait for your approval. The developer can therefore review the proposal before agreeing to it.

Some fixes come without a prompt. If the recommendation is to change a memory or to pause an agent, she makes that change herself.